**Detecting a dropped transcript batch**

A query in the Claude Agent SDK keeps running even when a batch of its transcript fails to reach the configured `SessionStore` (the durable mirror of session transcripts). The undeliverable batch is discarded, because mirroring is a best-effort operation. If store durability matters to you, set up alerting on the system message the SDK emits at that moment, whose subtype is `mirror_error`. A TypeScript loop can check for it:

```typescript
import { query, type SessionStore } from "@anthropic-ai/claude-agent-sdk";

declare const userInput: string;
declare const sessionId: string;
declare const sessionStore: SessionStore;

for await (const message of query({
  prompt: userInput,
  options: { resume: sessionId, sessionStore },
})) {
  if (message.type === "system" && message.subtype === "mirror_error") {
    console.log(message); // send to your alerting here
  }
}
```